**Can Claude fetch an uncached page, and is there a memory tool in Go?**

*Hi all! I'm building on the Claude API in Go and want Claude to read a status page that changes often, so a cached copy is no use to me. I also heard there's a memory tool. What are these called in the SDK?*

The Anthropic Go SDK provides the web fetch tool as `WebFetchTool20260318Param`. Setting its `UseCache` field to `anthropic.Bool(false)` bypasses the cache. The memory tool is `MemoryTool20250818Param`.

```go
fetch := anthropic.WebFetchTool20260318Param{
    UseCache: anthropic.Bool(false),
}
memory := anthropic.MemoryTool20250818Param{}
```

Both are Anthropic-defined tools, so their `Name` and `Type` fields can stay at their zero values. To put either one in the request's `Tools` slice, wrap it in `anthropic.ToolUnionParam` using its matching `Of*` field.